# Decision guide: automatic or manual context compaction for a Claude application

Compaction summarizes a conversation once token usage passes a threshold and continues from the summary. These questions, based on Claude Cookbook guidance dated November 24, 2025 for the Anthropic Python SDK 0.74.1 or later, point to an approach.

**Are you using Opus 4.6?** Server-side compaction is recommended, because it manages context with no SDK-level configuration. SDK-based compaction remains useful with an older model or when a different, cheaper model should write the summaries.

**Is it an agentic workflow with client-side tools?** Use `tool_runner` with `compaction_control`. It works best with standard tool use, file operations, database queries and API calls.

**Does the workflow rely on server-side web search tools or server-side extended thinking?** SDK automatic compaction is a poor fit for both. As of November 2025 it did not work optimally with server-side sampling loops such as web search: cache tokens pile up across the loops, so cached content rather than real conversation history can set off compaction too early.

**Is it a conversation driven by a user, with no tools?** Write the compaction into your chat loop. Good candidates are long brainstorming sessions, tutorials that run for dozens of exchanges, rounds of feedback on drafts, designs or solutions, and any multi-turn chat interface.

| Aspect | Tool runner | Manual chat loop |
|---|---|---|
| Trigger | Automatic at the threshold | Your own threshold check |
| Summary | SDK makes the request | Your explicit API call |
| History | SDK replaces messages | You replace the list |
| Use case | Agentic workflows with tools | User-driven conversations |

The manual route costs more code, and in return it gives full control over when and how compaction happens.